**Using a plugin's skill in a GitHub workflow**

When the skill you want ships inside a plugin and not in your repository's `.claude/skills/` directory, the Claude Code GitHub Action needs the plugin installed before it can run the skill. The invocation also carries a namespace: the plugin name, a colon, then the skill name, as in `/plugin-name:skill-name`. That string goes in `prompt`. Installation is handled by two other inputs on the same step, `plugin_marketplaces` and `plugins`.

```yaml
plugin_marketplaces: "https://github.com/anthropics/claude-plugins-official.git"
plugins: "code-review@claude-plugins-official"
```